A session started with `claude --cloud` runs Claude Code on cloud infrastructure, and you can open it on claude.ai or in the Claude mobile app to check progress or interact with it directly. Claude may ask a question while you're away, leaving the session idle. You can still answer when you come back, up to environment expiry, and the session continues from your answer.